**When Claude's output falls outside your expertise**

Judging an answer is hard without knowing what good looks like. Among the self-selected Claude Academy participants Anthropic interviewed for its report of 2026-09-10, missing subject knowledge topped the list of named obstacles to checking Claude's work. The suggested remedy relies on people: identify who can give a second read in unfamiliar domains and contact them before the work goes out. It runs both ways, since five minutes of your time on a colleague's question in your specialty makes their check possible. The report calls this building a panel of experts.